Priya teaches a civics class and wants a real case of a company limiting an emergency carve-out. Her students assumed that any official who says the word "urgent" could obtain a Claude user's information from Anthropic without a court document.

Anthropic's policy on government requests shows a narrower rule. Normally, Anthropic releases information about customers or end users only under valid legal process, such as a validly issued subpoena or warrant. The emergency exception has two conditions that go together. First, Anthropic must believe that there is an emergency that may result in imminent physical harm or death. Second, providing the information without delay must be something that may avert that emergency.

Priya can point out that the first test rests on Anthropic's own belief about the situation, and that a requester's label of urgency is not one of the two conditions.